Three 400 errors in the Claude Messages API can point to a `tool_result` sent after its call's final result:

- `each tool_use must have a single result`: no response from Claude lies between the two results.
- `was sent after the call ended`: the call had a running result (`status: "running"`), then a final one, then this one.
- ``unexpected `tool_use_id` found in `tool_result` blocks``: the call's first result was already final, so the call was never async.

In all three cases, drop the later result, because a call takes nothing after its final result.